**Hard-to-see changes that invalidate preserved thinking**

An image or document URL can stay the same while the content behind it changes. An MCP server can return a different tool list than it did earlier. Code can omit a thinking block, move it, or restore one that it had removed. Each of these can explain a failed thinking block on a Claude model with preserved thinking, such as `claude-haiku-5-5`, even though `system`, `tools`, and `messages` seem unchanged. Look for them when a Claude API response, requested with the beta header `thinking-binding-controls-2026-08-01`, has an `input_transformations` entry whose reason is `prefix_binding_mismatch`.